**Too much output or too much time for one request**

One request to the Claude API has bounds on how much it can output and how long it can run. A turn that needs to exceed either bound, or a lengthy reply that keeps ending mid-sentence or mid-tool-call, calls for Resumable Messages. This beta feature continues a paused turn in a later request by means of a resumption token. One caution applies: because it is built for long responses, brief ones may not receive a token.